The OBF token, which a Zoom Meeting SDK bot uses to join external meetings, comes from the Zoom REST API in the "Transcription Bot (Linux)" guide of the partner-built Zoom plugin for Claude. The guide sends a POST request to the user token endpoint with `type=obf` and `ttl=7200` in the query string, and supplies an access token in an `Authorization: Bearer` header.

```bash
# Via REST API
curl -X POST "https://api.zoom.us/v2/users/{userId}/token?type=obf&ttl=7200" \
  -H "Authorization: Bearer YOUR_ACCESS_TOKEN"
```